**We're about to take the Postgres session store example from the Claude Agent SDK for Python into production. What tends to bite people with it?**

Three Postgres-specific things need attention in this reference adapter. First, size the `asyncpg` connection pool to at least the number of concurrent sessions you expect, and don't share that pool with request-handler code that holds connections.

Second, the table grows without bound, so add a retention job along the lines of `DELETE WHERE mtime < ...`.

Third, Postgres `jsonb` reorders keys. That is safe under the `SessionStore` contract, but you shouldn't byte-compare entries. Remember too that the adapter isn't maintained as production code, so load-test your copy at your expected throughput.